During a code review, a cloud engineer flags a deploy script that lets callers reach a Cloud Run service with no Google credentials. It looks like a mistake, and he proposes turning the check back on.

For Claude apps gateway, the service that Claude Code clients connect to, the setting is required. Cloud Run's invoker IAM check has to allow unauthenticated requests because the gateway runs its own OpenID Connect (OIDC) sign-in and its clients don't send a GCP token.

Authentication still happens one step later: the gateway's OIDC sign-in authenticates the request once it reaches the container, and `allowed_email_domains` in the `oidc` block of `gateway.yaml` gates which domains may sign in:

```yaml
oidc:
  allowed_email_domains: [example.com]
```

The Google Cloud worked example, not a supported production deployment, also keeps `--ingress=internal` set to limit the service to the corporate network.